**`egressProxyUrl` and an unreachable proxy**

`egressProxyUrl` gives Claude Desktop on 3P a fixed proxy address from managed configuration, and it comes with no direct fallback. If the proxy at that address is unreachable, requests fail, and the app does not switch to a direct connection. Plan for this before deploying the key, which is honored by Claude Desktop 1.44121.1 or later.